`low` and `medium`, the bottom two effort levels in Anthropic's sweep, involved little thinking on Claude Opus 5.5. Effort is the Claude API setting for how many tokens a response consumes. Over three runs of one prompt, `low` recorded 14–16 thinking tokens and 468–495 output tokens, while `medium` recorded 77–97 thinking tokens and 540–569 output tokens. A different prompt or a different Claude model will give different counts.